**Q: I'm connecting several exchange accounts at once through the TRES Finance plugin for Claude Code. If one of them fails, how will I find out which one and why?**

The plugin's tres-wallets-upload skill creates the queued exchange accounts with the `updateBatchInternalAccounts` mutation on the TRES MCP API, and then tells Claude to report success or failure for each account separately. For every failure, Claude is instructed to surface two fields, `issueType` and `errorMessage`. The mutation requests them in this part of its response:

```graphql
validationResults {
  iaIdentifier
  validationResult {
    issueType
    errorMessage
  }
}
```

Once the results are shown, the skill has Claude offer to retry the accounts that failed.